# Annotated request log: four rejections from the local session list

The log below follows one client calling the Claude Compliance API endpoint that lists local sessions, which are sessions run on users' machines. Headers are omitted. Each rejection is a 400 `invalid_request_error`.

**Attempt 1**

```text
GET /v1/compliance/apps/sessions/local?created_at.gte=2024-03-01T00:00:00
-> created_at.gte: Input should have timezone info
```

This endpoint refuses a timestamp without a UTC offset. Compliance API timestamps should be RFC 3339 with the offset spelled out, as in `2024-03-01T00:00:00Z` or `2024-03-01T00:00:00+00:00`.

**Attempt 2**

```text
GET /v1/compliance/apps/sessions/local?created_at.gte=2024-03-01T00:00:00Z&created_at.lt=2024-03-01T00:00:00Z
-> created_at.lt must be strictly after created_at.gte.
```

Both bounds name the same instant. Only the pairing of `created_at.gte` with `created_at.lte` tolerates equal values.

**Attempt 3**

```text
GET /v1/compliance/apps/sessions/local?created_at.gte=2024-03-08T00:00:00Z&created_at.lte=2024-03-01T00:00:00Z
-> created_at.lte must be at or after created_at.gte.
```

Here the dates are swapped. Moving the upper bound past the lower one fixes it, and so does removing either bound. With the dates in the right order, the first page arrives along with a `next_page` token.

**Attempt 4**

```text
GET /v1/compliance/apps/sessions/local?page=<token cut short in storage>
-> The page parameter is not a valid cursor for this request.
```

The client saved the token in a field that was too narrow, and the server could not decode what came back. The list and the local session messages endpoint both give this answer for a truncated or altered token, and for one issued by a different endpoint or under a different parent organization. The messages endpoint also gives it when the token came from another session or sort order. Recovery consists of resending the previous response's `next_page` value, untouched, to the endpoint that issued it (and, for messages, the same session).